Kindora's interactive voice tool for fundraising pitch practice acts as a program officer, asks challenging questions and then uses Claude to analyze the transcript against a nonprofit sales training curriculum. It began with a request from Briana Baker, a founder in one of Kindora's accelerator cohorts, who wanted to teach young people how to do fundraising pitches. Co-founder Justin Steele built it with Claude Code between 9 PM and 1:30 AM. When he showed it to the cohort the next morning, it was ready to use.